A logistics company summarizes delivery exceptions with Claude. One part of the system runs as a Lambda function, another as an ECS task, and a nightly batch job runs on EC2. The developer currently copies a long-lived secret into all three places and wants each workload to prove who it is using the AWS identity it already has.

Workload Identity Federation (WIF) on the Claude API fits this goal. With WIF, an AWS workload authenticates by exchanging an OIDC identity token that AWS has signed. The recommended way to obtain that token is to call `GetWebIdentityToken`, an API of the AWS Security Token Service (STS). The call works anywhere the workload has AWS credentials, which covers Lambda, EC2, ECS, and EKS. All three logistics components can therefore request a token from STS and exchange it for access to the Claude API.